`/claim-chart`, a skill in the litigation-legal plugin of Anthropic's anthropics/claude-for-legal repository, declares the following argument hint:

```
[--patent | --civil] [--infringement | --invalidity | --review] [--claim <n>] [--count <name>] [--target <slug>]
```

The first pair of flags selects the mode, either a patent claim chart or a civil element chart. When a user supplies neither `--patent` nor `--civil`, the skill's instructions tell Claude to ask which mode the user wants.